**Project names in a Receipts report**

Receipts, the Claude Code impact-report plugin, prints project names verbatim in its report. For that reason the receipts skill reads the names back to the user before the user sends the report anywhere. To scope the report down, the user runs `/receipts for <project>`, as in this example:

```
/receipts for myrepo # scope to one project
```